A veterinary clinic's intake summarizer is written in Rust, and its developer is about to fork the Anthropic client library. Three Claude API additions have caught their eye: a request option, a value in the reply and a whole endpoint. The installed version has no types or methods for any of them.

Forking is unnecessary, because the Anthropic Rust SDK (in beta) has a way around each gap:

| What the SDK lacks | What to use |
| --- | --- |
| A request parameter | `extra_field()` on the params |
| A response field | `serde_json::to_value(&message)?`, then index by name |
| An endpoint | The client's HTTP methods: `get()`, `post()` and the others |

For example, `params.extra_field("new_parameter", true)` adds a parameter that the params builder doesn't offer. Reading an untyped field requires the `serde_json` crate, added with `cargo add serde_json`. All three approaches work with the client that the summarizer already has.